Letting developers use approved models without first filing a request is the outcome that one Claude marketplace listing attributes to its governance features. In its account, the organization configures model allowlists, regions and budgets for each team a single time, and SSO, OIDC and SCIM come already set up. The listing belongs to Kilo by Anaconda, an AI coding agent, and files these features under "Governance built in."